**Even "still running" can be refused on a thread**

A running result, which only reports that an async call is in progress, isn't always accepted on a Claude Messages API message thread. Check two things before sending one, or before sending a late result. Did the previous response leave a server tool call, an MCP connector call, or a run of Claude's code unfinished? Was the tool defined through a `tool_addition` block, from the mid-conversation tool changes beta? A yes to either means that you should expect a 404 with code `thread_not_found`.